**`claude mcp remove quickstart`**

`claude mcp remove quickstart` deletes the Claude Code entry for the MCP server registered as `quickstart` in the "Build your first MCP server for Claude" quickstart. It is the second of two cleanup steps. First press `Ctrl+C` in the terminal where the server is running. Then run the command from the `mcp-quickstart` folder:

```bash
claude mcp remove quickstart
```

On success, Claude Code prints `Removed MCP server "quickstart" from local config`.